# Troubleshooting: a deployment run looks both failed and successful

**Setting.** A monitoring job on Claude Platform on AWS reads Managed Agents deployment runs, the records of each firing of a deployment, from the beta List Deployment Runs endpoint (`GET /v1/deployment_runs`). Its request is authenticated with AWS SigV4 signing and uses no Anthropic API key:

```bash
curl https://aws-external-anthropic.$AWS_REGION.api.aws/v1/deployment_runs \
    -H 'anthropic-version: 2026-10-21' \
    -H 'anthropic-beta: managed-agents-2026-04-01' \
    --aws-sigv4 "aws:amz:$AWS_REGION:aws-external-anthropic" \
    --user "$AWS_ACCESS_KEY_ID:$AWS_SECRET_ACCESS_KEY" \
    -H "x-amz-security-token: $AWS_SESSION_TOKEN" \
    -H "anthropic-workspace-id: $ANTHROPIC_AWS_WORKSPACE_ID"
```

**Symptom.** In the unit tests, one run is counted once as a success and once as a failure.

**Cause.** The test fixture was copied from Anthropic's placeholder sample response, which fills in `"session_id": "session_id"` next to an `error` of type `"environment_archived_error"`. Real runs never look like that. Exactly one of `error` or `session_id` is non-null: a session ID means that creation succeeded, and an error means that it failed.

**Fix.** Split the fixture into two runs, one with a null `error` and one with a null `session_id`. Keep all eight fields in each: `type` (set to `"deployment_run"`), `id`, `deployment_id`, `created_at`, `agent`, `trigger_context`, `session_id` and `error`. Then branch once, as in this Python function over a parsed run:

```python
def describe(run):
    if run["error"] is not None:
        return f'{run["id"]} failed: {run["error"]["type"]}: {run["error"]["message"]}'
    return f'{run["id"]} created session {run["session_id"]}'
```

An `error` object supplies both a `type` and a `message`, so the failure line can print them together. To fetch only failed runs, add the query parameter `has_error=true`.